A developer pairing thinking with a tightly specified JSON schema on Claude Opus 5.5 doesn't need to leave room in the schema for the model's reasoning, because the schema doesn't constrain it. The Claude API enforces structured outputs on this model with a grammar compiled from the schema, and the grammar state starts fresh from one section to the next. That reset of grammar state also applies to Claude Mythos Preview and to the remaining models numbered 5.5 or lower.